Where can Claude responses be streamed with stable status? The answer has seven entries:

- Claude API
- Claude Platform on AWS
- Microsoft Foundry
- Claude Models on Google Cloud (Anthropic managed)
- Claude Models on Google Cloud (Google managed)
- Amazon Bedrock
- Amazon Bedrock (`bedrock-runtime`)

A client that expects plain server-sent events should note one exception in this list of platforms for streaming messages: the endpoint that does not stream them is `bedrock-runtime`.